**We reach Claude through Amazon Bedrock's bedrock-runtime. Will we have to switch providers to get the bash tool?**

No switch is needed. The bash tool is available on every model through the Messages API, meaning `/v1/messages` with the `bash` tool, and Amazon Bedrock (bedrock-runtime) is a supported platform. The full list is:

- Claude API
- Amazon Bedrock
- Amazon Bedrock (bedrock-runtime)
- Claude Platform on AWS
- Claude Models on Google Cloud (Anthropic managed)
- Claude Models on Google Cloud (Google managed)
- Microsoft Foundry

Its status is stable on all seven. The current version is declared in the request's `tools` list as `{"type": "bash_20250124", "name": "bash"}`. On any platform it remains a client tool, so your application runs the commands and returns their output to Claude.